In a meeting-notes product, four users open the live summary panel, where Claude's text appears piece by piece. From that moment, short background requests such as title suggestions hang until one of the summaries finishes. The Java service had given a single four-thread pool to both of its client's executor settings.

Those settings in the Anthropic Java SDK do different jobs. The `completionExecutor` starts async requests, processes their responses and runs chained callbacks. The `streamHandlerExecutor` runs the handlers of async streams, and each stream holds one of its threads until the stream ends. With one bounded pool behind both, a few streams can take every thread and delay all other async calls.

The same bounded executor should never go to both. The service can give each setting its own executor. For `completionExecutor`, available in the latest SDK version, `Executors.newVirtualThreadPerTaskExecutor()` suits Java 21 or later and `Executors.newCachedThreadPool()` suits earlier versions.